**Q: What are my authentication options for a custom MCP server in Claude Tag?**

Claude Tag gives you three:

* **Sign in**: an admin signs in to the MCP server once, and Claude acts as that account.
* **Fixed headers**: Claude sends an API key or token in a request header, and nobody signs in.
* **Plugin and credential**: a plugin declares the server, and a custom connector (the kind you add for a service that isn't in the connector list) holds a credential of another type, such as **OAuth 2.0 client credentials**.

Whichever method you pick, the MCP server must be a remote endpoint that Claude can reach at a URL over the internet.